# Briefing for Organization Admins: Claude Code 2.1.277

This briefing collects the items in the Claude Code 2.1.277 changelog that touch admin settings and the infrastructure an organization operates.

**Cloud environments.** On Team and Enterprise plans, the environment picker in Claude Code on the web is now divided into Personal and Organization sections. Admins can share a personal environment with the organization. Opening an organization environment from the Code tab shows a read-only summary, and edits are made under Admin settings → Cloud environments.

**A renamed setting.** The admin Claude Code setting that was labeled "Web" now reads "Cloud sessions". The redundant read-only Mobile row beneath it was removed.

**Claude Tag.** Access bundles in Claude Tag include a credential preset for Pylon. Admins can now point that preset at Pylon's EU host.

**Model visibility.** For users on the Anthropic API, Fable always appears in `/model`. The entry is greyed out only when the organization's settings disable it.

**Claude apps gateway.** Two options arrived for operators who use proxies:

- `CLAUDE_GATEWAY_PROXY_IS_EGRESS_BOUNDARY=1` is meant for gateways whose only egress is a forward proxy. Every outbound request then hands the hostname to the proxy instead of resolving it locally.
- An optional `headers:` map on gateway upstreams sends static headers to a proxy that the operator runs in front of a provider.